SEP-991, titled "Enable URL-based Client Registration using OAuth Client ID Metadata Documents", is a Standards Track proposal for the Model Context Protocol (MCP). Paul Carleton and Aaron Parecki are its authors, and it was created on 2025-07-07. Its status is Final, and it is preserved as a historical record of the design as accepted. Protocol changes made after finalization do not appear in it, so the authoritative requirements come from the current MCP specification and its changelog.